Kodif's founders had built Uber's customer service automation platform, which saved Uber an estimated $5-6 billion annually, according to Anthropic's case study. That experience showed them an opportunity to use AI to move support from a necessary expense to a strategic asset. Chyngyz Dzhumanazarov, co-founder and CEO at Kodif, described the habit they set out to change: "Most companies consider customer support a necessary evil and try to solve challenges by throwing more people at the problem rather than investing in technology."